Hannah ran `ant auth login` yesterday and assumed Claude Code would start using that account. It still uses her claude.ai login. Her teammate Omar, whose machine was set up for federated identity, sees the opposite.

Both are seeing how Claude Code ranks the active Anthropic profile. A profile is a named credential configuration file, and the active one is set by the `active_config` file in the Anthropic configuration directory, or is the profile named `default`. Its rank depends on its auth mode:

- `oidc_federation` (Workload Identity Federation): above a claude.ai login. This is Omar's case.
- `user_oauth` (`ant auth login`, or a Console sign-in without an API key): below a claude.ai login that still works. This is Hannah's case.

To put her profile first, Hannah names it in `ANTHROPIC_PROFILE`, since a named profile ranks above a claude.ai login in either mode.